**Choosing a way forward after running out of usage**

Repeatedly running into limits while coding in larger repositories on Claude Pro points toward upgrading to Max, and consistently hitting limits on Max points toward Ultra. For an intensive coding sprint, a Pro, Max, or Ultra subscriber using Claude Code can move to a Claude Console account and buy API usage credits. Waiting for the usage limits to reset is also possible on all three plans. To keep using Claude on the existing plan after a limit is reached, the feature to enable is usage credits.